A chief executive has two minutes between meetings and will read only the top of the marketing team's monthly report. The marketing manager preparing it needs to know what that opening will contain.

In the `performance-report` skill of Anthropic's Marketing plugin (knowledge-work-plugins repository), the first section is the Executive Summary, and it has three parts. It begins with a 2-3 sentence overview of performance in the period. It then gives a headline metric with its trend direction, stated as up, down or flat versus the prior period. It also names one key win and one area of concern. From those few lines the chief executive gets the overall picture, the direction of the main number, a single success and a single problem.